**Q: A teammate's review comment on my Claude Managed Agents PHP code says only "stream-first." What does that mean?**

Your teammate wants the session's event stream opened before the `user.message` is sent. A Managed Agents stream delivers only the events that occur after it opens. If you send the message first, anything that happens before the stream opens will not appear on it. With the Anthropic PHP SDK's beta methods, the rule comes down to call order: `streamStream()` goes ahead of `events->send()`, and you iterate afterward.

```php
$streamingClient = new GuzzleHttp\Client(['stream' => true]);

// 1. Open
$stream = $client->beta->sessions->events->streamStream(
    $session->id,
    requestOptions: ['transporter' => $streamingClient],
);

// 2. Send
$client->beta->sessions->events->send(
    $session->id,
    events: [[
        'type' => 'user.message',
        'content' => [['type' => 'text', 'text' => 'Review the auth module']],
    ]],
);
```